**Q: A script in my self-hosted Claude Managed Agents sandbox on Kubernetes fails TLS against one particular host, while other HTTPS hosts connect fine. The same host works from my laptop. What could cause that?**

Look at the root certificate where that host's chain ends. Both images of the Kubernetes sandbox recipe for Claude Managed Agents omit four roots from their trust store: emSign ECC Root CA - G3, emSign Root CA - C1, emSign ECC Root CA - C3 and AAA Certificate Services. If your script relies on the image's trust store and the host's certificate chain terminates only at one of those roots, the TLS connection cannot be made. Two conditions define this gap: the program reads the image's store, and the chain ends at no root other than an omitted one.